Agentic workflows provide structured orchestration for multi-step processes, according to Anthropic's guide "Building Effective AI Agents". A workflow defines the sequence in which agents execute tasks across distributed environments and the conditions under which they do so. The guide presents agentic workflows as supporting its two multi-agent architecture patterns, the centralized (supervisor-led) and the decentralized (peer-to-peer).